**Checklist for a 400 tied to the `model` object**

A 400 response from Claude Managed Agents after a change to model settings can mean the model was asked for something it lacks. Ask two questions. Does a session's override of the agent's model request an effort level, such as `xhigh` or `max`, that this model doesn't support? If so, look at `effort` in the per-session `model` override. Is a geography pinned on a model that has no geographic inference pinning? If so, the key at fault is `inference_geo`.